Five minutes or one hour: those are the two cache lifetimes that C# code can name for prompt caching on the Claude API, written `Ttl.Ttl5m` and `Ttl.Ttl1h`. Naming one is optional. The value belongs in the `Ttl` property of the cache marker class, `CacheControlEphemeral`, which sets its own `Type` to `"ephemeral"` without help from the caller.

```csharp
System = new List<TextBlockParam> {
    new() {
        Text = longSystemPrompt,
        CacheControl = new CacheControlEphemeral { Ttl = Ttl.Ttl5m },
    },
},
```